At the end of harvest, an orchard-management service must produce yield calculations for every block of trees its growers track. Nothing is interactive, so the developer wants to submit the jobs in bulk, but worries that bulk jobs cannot run scripts or will price them differently.

Neither worry holds on Claude Platform. The code execution tool, which lets Claude run Bash commands and file operations in a sandboxed container, can be included in Messages Batches API requests. The tool is declared like this:

```json
{"type": "code_execution_20250825", "name": "code_execution"}
```

Code execution calls made through the Messages Batches API cost the same as those in regular Messages API requests. That pricing is no extra charge beyond tokens when `web_search_20260209` or `web_fetch_20260209` (or later) is in the request, and billing by execution time otherwise.